**Is there a separate command for listing versus reading?**

*Writing the dispatcher for Claude's memory tool. I expected one command to list the directory and another to open a file. What will Claude send?*

The `view` command covers both, and the `path` tells them apart. On the Claude API, Claude 4 and later models check the memory directory with this `tool_use` block:

```json
{
  "type": "tool_use",
  "id": "toolu_01C4D5E6F7G8H9I0J1K2L3M4",
  "name": "memory",
  "input": {"command": "view", "path": "/memories"}
}
```

To read one file, Claude sends the same shape with a file path in `input`:

```json
{"command": "view", "path": "/memories/customer_service_guidelines.xml"}
```

The block's `name` is `memory` in both cases. Your application runs the request, so route `view` according to whether the path names the directory or a file, and reject paths outside `/memories`.